Whatever a genuine slow tool hands back after running in the background, a test suite's report for example, deserves no trust from the program that passes it to Claude. With async tools on the Claude Messages API, a loop starts slow work, tells Claude that the call is running, and later delivers the output as a final result. The precaution for that real output is escaping its angle brackets, the `<` and `>` characters.